# Worked example: replacing one header on a Claude API telemetry destination

A team exports OpenTelemetry spans from the Claude API to `https://otel.example.com`. Their telemetry destination, the record of that OTLP/HTTP endpoint and its delivery headers, has five headers: `x-token`, `x-team`, `x-env`, `x-region` and `x-tier`. They want a new value for `x-token`.

**Step 1: count the bytes.** The resulting headers must fit the same limits as on create. When an update sets a value, each stored value that it leaves unset counts as 4,096 bytes toward the 16,384-byte limit, since you can't read its true length. Four untouched headers come to 4 × 4,096 = 16,384 bytes, which leaves no room for the token. With four or more other headers, their values have to be sent again.

**Step 2: include `endpoint_url`.** Setting a header value requires it, and the current URL is accepted. The field holds the base URL, allows up to 2048 characters and follows the create rules. A new path alone keeps the registered headers, while a new hostname or port removes all of them first, so such a request must carry the new endpoint's headers.

**Step 3: send the request,** whose JSON body must have at least one field.

```bash
curl https://api.anthropic.com/v1/organizations/telemetry_destinations/$DESTINATION_ID \
    -H 'Content-Type: application/json' \
    -H 'anthropic-version: 2026-10-21' \
    -H "Authorization: Bearer $ANTHROPIC_API_KEY" \
    -d '{
      "endpoint_url": "https://otel.example.com",
      "headers": {
        "x-token": "rotated-token",
        "x-team": "platform",
        "x-env": "prod",
        "x-region": "east",
        "x-tier": "gold"
      }
    }'
```

**Step 4: handle a conflict.** Suppose a colleague renames the destination while this update runs. The API answers with a 409 `conflict_error`, and the team reads the destination again before retrying.